**Warning readers that a floor view is not live**

Anyone looking at a Claude for Manufacturing floor view is told in writing that it reflects an export rather than current conditions: "State as of the last export, [timestamp]. Not live." A second notice says "Positions are approximate." The same line identifies the density mode and the OEE cutoffs in force.

```html
<figcaption>Full view · good at or above 75%, poor below 60% (defaults, not confirmed for this plant) · State as of the last export, Aug 31, 2026 23:00. Not live. Positions are approximate.</figcaption>
```

The plugin's artifact style guide assigns all of this to the caption under the floor schematic.